**Before I trust Anthropic's numbers on cheaper subagents for coding, what was the test setup?**

Anthropic used 134 repository coding tasks, each graded pass or fail by tests hidden from the agent. Every task got five attempts in each of three runs, from October 21 to 23, 2026. The sessions ran on Claude Managed Agents with its own multiagent orchestration, the `multiagent_20261001` type. One predefined agent served as the subagent, and both inline agents and dynamic workflows were turned off.

The reported configurations were Claude Opus 5.5 alone at `medium` and at `low` effort, and Claude Opus 5.5 at `medium` orchestrating Claude Haiku 5.5 subagents at `medium`, with and without a delegation prompt. Reported costs are token costs at list prices with 5-minute prompt caching, and session runtime is excluded.